A pharmacy-delivery startup is replacing its demo script with a client that customers will rely on. The agent's functions only look up courier positions, finish quickly and need no sign-off. The backend is TypeScript.

For these Claude Managed Agents custom tools (tools that your application executes), the SDK's session tool runner is the right choice, because no call needs approval. It exists in Python, TypeScript and Go. It skips denied and closed calls, serves subagents, reconnects and retries its sends.

The choice changes in three cases: a tool uses the `auto` or `always_ask` permission policy, calls run longer than the runner's 325 seconds, or the client is written in another language. The starting point then is the reference custom tool loop, provided for Python and TypeScript. A session that starts workflow runs needs a loop that follows runs.